**My score creeps up each round. Am I still making progress?**

*The last several rounds on my Claude app's eval were each slightly higher, so I assume the prompt edits are working. The intervals overlap, though.*

Overlapping intervals suggest otherwise. When several consecutive rounds fail to move the score outside noise, you are likely on a plateau, even if the point estimates drift upward. Pause content changes and spend a round sorting the remaining train-split failures by root cause. Some will be artifact gaps, where the model lacked a fact it needed and more content can help. Others may come from grader disagreement, harness or infrastructure errors, the artifact's structure or plain variance, and another content round can't move those.